**Q: How does the Baton plugin store a task, and what keeps the records in order?**

Baton, the Claude Code memory plugin, treats every task as a folder with a logbook in it. Four local hooks maintain that arrangement:

- `SessionStart` runs when a session starts.
- `UserPromptSubmit` runs when a prompt is submitted.
- `Stop` runs when Claude finishes responding.
- `PostToolBatch` is the fourth hook; the marketplace listing names it without describing its trigger.

All four depend on running Baton in Claude Code, whether in the terminal, the IDE or the desktop app's Code tab. They do not load in a claude.ai chat.